**Budgeting a replay of long conversations**

Number of requests times their input size, priced at today's fetched rates: that product is the estimate for resending captured conversations through the Claude API's `/v1/messages` endpoint. No replayed call there is free, so the estimate should be approved once, for the whole measurement budget, ahead of the first run. When testing whether thinking blocks on Claude Fable 5.1 survive the preserved-thinking check, a first attempt can be kept smaller with two flags of the Python probe `drop_block_probe.py`: `--max-requests` and `--max-conversations`.